After Ben edited the HKLM registry policy, developers on WSL saw a warning when Claude Code launched, and their Linux-side rules stopped applying. He had typed `"yes"` for the option that makes WSL follow Windows policy.

That option is the Claude Code managed setting `wslInheritsWindowsSettings`. On Claude Code v2.1.282 or later, it accepts `true` and `false`, quoted or unquoted, and `null` is read as removing the key. When an admin-controlled Windows source sets anything else, such as `"yes"`, that source counts as a present admin document with the Windows policy chain turned on. Claude Code then skips both `/etc/claude-code` and HKCU, and a startup warning names the key.

Ben fixes it by replacing `"yes"` with `true`, or with `"true"`, which is read the same way. To withdraw the key instead, he can set `null`.